Agent Skill authoring starts from a default assumption: Claude is already very smart. A Skill's instructions should therefore add only context that Claude doesn't already have. Each piece of information in a draft can be challenged with three questions:

- Does Claude really need this explanation?
- Can I assume Claude has this information?
- Does this paragraph justify its token cost?

An explanation of what a PDF file is, for example, fails the test, since Claude can be assumed to have that information.